**Q: If the agent isn't blocked on a slow tool in an async Claude Managed Agents session, who receives the result when it finishes?**

The script that made the call receives it. With async tools (beta) enabled, the agent writes a short script to call the tool, and that script, running on Anthropic's servers, waits in the agent's place. The agent then reads the script's output. A typical sequence goes like this: your app assigns a task, the agent starts a script, and the script calls a tool that runs for minutes. Your app sends another message and gets a reply in the meantime. The tool then returns to the script, the script gives its output to the agent, and the agent answers your app.